Every task that Rafael, a team lead, hands to his coding agent begins with the same pasted paragraph about following the Python style guide. He suspects that standing instructions belong somewhere other than the task text, but he has only ever set the tool list and the edit approval.

The Claude Agent SDK's `query` function accepts more options than `allowedTools` and `permissionMode`. Among them are `systemPrompt`, which gives Claude a custom system prompt, and `mcpServers`. Rafael's style rule fits in `systemPrompt`, on the same options object as the other fields. In the TypeScript SDK:

```typescript
import { query } from "@anthropic-ai/claude-agent-sdk";

for await (const message of query({
  prompt: "Add type hints to all functions in utils.py",
  options: {
    allowedTools: ["Read", "Glob"],
    permissionMode: "acceptEdits",
    systemPrompt: "You are a senior Python developer. Always follow PEP 8 style guidelines."
  }
})) {
  console.log(message);
}
```

In the Python SDK the field is `system_prompt` in `ClaudeAgentOptions`. The Python and TypeScript SDK references list all options.